Organizing testers on Bitrise from an AI assistant involves two tools: `create_tester_group` makes a tester group, and `add_testers_to_tester_group` puts testers in it. A workspace group is made with `create_workspace_group`, and `add_member_to_group` adds a member to a group. On the app side, `create_connected_app` creates a connected app and `delete_app` deletes an app. These six tools come with Bitrise MCP, a mobile CI/CD plugin listed in the Claude marketplace.